**If I change a setting in the commercial-legal plugin, what happens downstream? Concrete cases would help.**

The `/commercial-legal:customize` skill in Anthropic's claude-for-legal repository gives three examples of what Claude should explain:

- When the liability cap fallback drops from 12 months to 6 months, `/review` flags anything above 6 months as a deviation, while deal-debrief entries that already exist stay as logged.
- When you add an escalation approver, redlines exceeding your own authority route to that person, and `/escalation-flagger` includes them by default for the matching risk band.
- When risk posture moves from middle to aggressive, Claude's sample wording is: "I'll accept more vendor-friendly positions without flagging them and shift the `[review]` bar higher."